How close does an organization's Claude API traffic come to its rate limits, and when does it peak? Two dedicated rate limit charts in the Claude Console answer that. The same pair shows the room left to grow, points to the limits an organization should request, and offers guidance for improving how often input is served from the cache. Both sit alongside the token and request charts on the **Usage** page, found at platform.claude.com/spending/api-usage.